**My understanding is that the planning step in the Operations plugin's change-request skill covers training and support too, not just dates. Correct?**

Correct. In the change-request skill of Anthropic's Operations plugin (repository anthropics/knowledge-work-plugins), Plan is the second stage of the assess-plan-execute-sustain framework, and it has four parts. The communication plan sets out who, what, when and how. The training plan identifies what skills are needed and how to deliver the training. The support plan covers the help desk, champions and FAQs. The fourth part is a timeline with milestones, which is the only one of the four devoted to scheduling.